A technical writer is building her first Claude Code skill. She can't remember whether the keys at the top of the file take hyphens, underscores or capital letters, and she fears a typo there will break the skill without warning.

Claude Code 2.1.186 eased both concerns. A skill's `SKILL.md` file has YAML frontmatter, the block of keys at the top. The keys `display-name`, `default-enabled`, `fallback` and `metadata.*` now accept three styles: kebab-case (hyphens), snake_case (underscores) and camelCase (capital letters joining words).

The release also changed what happens when the YAML frontmatter is malformed. Instead of failing silently, Claude Code loads the skill body with empty metadata. A broken header therefore leaves her instructions loaded, though the metadata is empty.